**If Claude Fable 5.2 returns a tool call with no `text` block, I count that as silence. Correct?**

Only partly. Claude Fable 5.2 returns the updates it writes between tool calls as `thinking` blocks, so a step is silent when it has no `text` block and also no `thinking` block with text in it. That second test depends on `thinking.display`. At the default, `"omitted"`, every `thinking` block is empty, so you can't tell an update from silence. Count with `display` set to `"updates"` (beta, `thinking-display-updates-2026-08-18` header), which returns a short summary of each update, or `"summarized"`, which returns the updates along with summarized reasoning. Render the non-empty `thinking` blocks so that users see them.